**Ten hours and 200 searches: what has the agent spent?**

Ten hours of running time in a Claude Managed Agents (beta) session comes to $0.80, given the rate of $0.08 USD per hour. Two hundred web searches add $2, since 1,000 searches cost $10 USD. Model tokens go on top, charged at the list price of whichever model served them. The sum of time, searches and tokens is the session's list cost, the figure that a session budget limits.